**As far as I remember, one bad input schema wipes out every tool on an SDK MCP server, with no warning at all. Is that still how it works?**

That describes TypeScript Agent SDK versions before v0.3.286. In those releases, a single tool input schema that couldn't be converted to JSON Schema made the whole tool listing fail for a server created with `createSdkMcpServer()`. This warning did not exist yet, and none of that server's tools reached Claude.

From v0.3.286 on, the TypeScript Claude Agent SDK leaves out the tool with the unconvertible schema and emits a warning, which under Node.js has the code `CLAUDE_SDK_MCP_TOOL_SCHEMA_UNCONVERTIBLE`. If all of a server's tools disappear silently, check whether your SDK version is older than v0.3.286.